**Reading the final cost when a session pauses at its cap**

A client that wants the cumulative usage and list cost of a Claude Managed Agents (beta) session paused at its budget can take them from the event right before the session goes idle. That event is `session.usage`, and it always immediately precedes `session.status_idle` with `stop_reason` `budget_reached`. Earlier in the stream, threads announce their pauses through `session.thread_status_idle` with the same reason. Open workflow runs that were not yet idle are reported through `workflow_run.status_idle`.